**How to connect PingOne to Claude with SAML and SCIM on an Enterprise plan**

These steps set up single sign-on (SSO) through SAML and provisioning through SCIM for a Claude Enterprise plan, with PingOne as the identity provider (IdP). The values you paste into PingOne come from the WorkOS setup flow, which is the SSO setup flow in Claude's Identity and access settings.

1. **Add the application.** In the PingOne admin console, open Connections → Applications → + Add Application. Pick "SAML Application," enter "Claude" as the name, and click "Configure."
2. **Enter the service provider (SP) details.** Choose "Manually Enter" and supply the ACS URL and Entity ID shown in the WorkOS setup flow.
3. **Send metadata back.** Download the PingOne IdP metadata, then upload it in the WorkOS setup flow when the flow prompts you for it.
4. **Map the SAML email.** In Attribute Mappings, map `email` to the PingOne Email Address attribute.
5. **Turn on SCIM.** Go to the Provisioning tab of the application settings, enable Outbound Provisioning, and enter the SCIM endpoint URL and access token from the WorkOS setup flow. SCIM is offered only on Enterprise plans and eligible Console organizations.
6. **Map the SCIM email.** Point `emails[primary].value` at the PingOne Email Address attribute, the same one used in step 4. It is critical that SAML and SCIM draw on identical attribute sources.
7. **Assign and enable.** Under Populations, assign the user population that should access Claude. Enable the application and click "Save."